Two data engineers at a weather analytics startup see the same log line on their test hosts: `[runner:exit] account workload drained — exiting`. Amara had just archived her trial session. Felix's session never began working and showed a git error containing `could not read Username for` and the git host's URL.

Both are trying Claude Code self-hosted environments (public beta on Team and Enterprise plans), where a runner process executes cloud sessions on the organization's machines and exits by design when it has no session left.

The remedy depends on why the session went away. After archiving or deleting a session, as Amara did, starting the runner again is enough. When a session failed to start, the cause has to be fixed first. Felix's error means the runner had no HTTPS credentials for that host, so he can supply them and then start the runner again.